When every employee already has a Google Workspace or Cloud Identity account, an administrator can give Claude Desktop on 3P access to Google Cloud's Agent Platform (formerly Vertex AI) without preparing anything on each device. Each person signs in to Google from within the app, and Cloud Audit Logs attribute activity to that individual user. This approach is called in-app Google sign-in, and its configuration keys begin with `inferenceVertexOAuth`. Short Google Cloud session policies can cause repeated sign-in prompts under it.